A library's systems developer, Amara, has an MCP app with one tool that searches an outside catalog service and another that cancels a hold. Before she submits it to the Claude connector directory, she wants to know how to label what each tool does.

The directory checklist in the `build-mcp-app` skill (`mcp-server-dev` plugin, anthropics/claude-plugins-official) makes tool annotations a hard review criterion. Every tool must set `annotations.title` plus the hints that apply to it. Fetch and search tools set `readOnlyHint: true`. Write tools use `destructiveHint` / `idempotentHint`. Any tool that reaches an external system sets `openWorldHint: true`. Amara's search tool only reads and calls an outside service, so its annotations are:

```
annotations.title: "Search catalog"
readOnlyHint: true
openWorldHint: true
```

Her cancel tool is a write, so it gets a title and the write hints.